Whether a user takes part is what separates two OAuth terms in the Zoom plugin's `zoom-oauth` skill. An exchange among a user, a client and a server (user ↔ client ↔ server) is called three-legged OAuth. An exchange between only a client and a server (client ↔ server), with no user, is called two-legged OAuth. For backend services, the skill's glossary gives the term Machine-to-Machine, shortened to M2M.